**Why pushes to a subscribed draft start no review**

A developer subscribes a draft GitHub pull request to reviews on every push, pushes a commit, and sees no new review begin. The subscription has not started yet. In Claude Code Review, a subscription created on a draft by commenting `@claude review always` becomes active only when the pull request is marked ready for review, since automatic reviews skip drafts.